# How to edit the network values in Claude Code's `settings-hipaa.json`

The HIPAA settings example in the anthropics/claude-code repository ships `settings-hipaa.json` with placeholder network values. Edit them before you deploy the file as `managed-settings.json`. Several of the edits involve `NO_PROXY` and `no_proxy`, the two variables that list hosts whose traffic stays off the proxy.

**Set the proxy.** Four proxy variables contain the placeholder `proxy.example.internal:8080`. Replace it with your proxy in all four. If your organization has no proxy, delete those four lines along with the two `NO_PROXY` lines. Do one or the other, because an unedited placeholder stops Claude Code from starting.

**Route exports to your collector.** Point `OTEL_EXPORTER_OTLP_ENDPOINT` at your own collector. Then add the collector's host to `NO_PROXY` and `no_proxy`, beside `localhost` and `127.0.0.1`. The collector entry sends exports straight to the collector, which matters because a corporate proxy often can't reach an internal host. The two loopback entries keep local HTTP MCP servers and other loopback endpoints off the proxy. One case differs: when your proxy is the only route to the collector, leave only `localhost` and `127.0.0.1` in those variables.

**List the hosts for sandboxed commands.** Replace the placeholder hosts in `sandbox.network.allowedDomains` with your Git host and your package registry. When either host is internal, add it to `NO_PROXY` and `no_proxy` too. Without that entry, the sandbox forwards those requests to your corporate proxy.